# How to set up a Cardputer-Adv with the cwc-makers plugin

The cwc-makers plugin for Claude Code prepares an M5Stack Cardputer-Adv, the device in the Code-with-Claude Makers kit. These steps take it from unconfigured to working.

**1. Check the host machine.** The computer running Claude Code needs Python 3.10+. Git is optional. When git is missing, the plugin's setup command fetches what it needs through a curl+tar download instead.

**2. Install the plugin.** Enter this command in Claude Code:

```
/plugin install cwc-makers@claude-plugins-official
```

The part before the `@` names the plugin, and the part after it names the marketplace, `claude-plugins-official`.

**3. Connect the device.** Plug the Cardputer-Adv in over USB-C.

**4. Start onboarding.** Type the slash command:

```
/maker-setup
```

Claude first clones the `moremas/build-with-claude` repository from GitHub. It then detects the connected device, flashes UIFlow 2.0 firmware onto it, and installs an app bundle made up of Claude Buddy, Hello and Snake.

**5. Press the button when prompted.** One step has to be done by hand, which is pressing the download-mode button on the back of the device. Claude walks you through it.

**6. Pair the device.** When onboarding finishes, the Cardputer-Adv is a working pocket computer that pairs with Claude Desktop over BLE.